**Sending a per-turn reminder without editing history**

A reminder meant for a single turn still has to remain in the transcript once sent, because the Claude API's preserved thinking check fails if anything before a replayed `thinking` block is removed. Two forms only ever append. The non-beta one is a text block positioned after the `tool_result` blocks and left there permanently. The beta one is a turn-scoped system message, added after the tool results while all previous copies stay where they are, and it is set with `clear_at: "next_user_message"`. With Claude Sonnet 5.5, avoid repeating either after each tool result.